Suppose a privacy counsel takes the data protection impact assessment (DPIA) workflow she has handled manually and encodes it as a Claude skill that embeds her firm's template and approval flow. Her colleagues across the legal team can then use it right away. Anthropic offers this illustrative case in its Claude for legal adoption roadmap to show one strong sign of a working pilot: the pilot's champions have begun building skills of their own.